**"Why can't I just name the model?"**

Kwame tuned the prompts of his code-review server against one favorite model. The server borrows whatever model the user's app provides, and he is searching for a setting that forces his choice.

In Model Context Protocol (MCP) Sampling, where a server requests completions through the client, a server cannot simply request a specific model by name. The client may have no access to that exact model, or it may prefer an equivalent from another provider. MCP answers this with model preferences, which combine abstract capability priorities (`costPriority`, `speedPriority`, `intelligencePriority`) with optional `hints` that suggest models or model families. Kwame can state his needs and suggest his favorite, but the client makes the final selection.

Sampling is deprecated as of protocol version `2026-07-28`. Existing servers like Kwame's should migrate to integrating directly with LLM provider APIs, and new ones should not adopt it.